The system prompt and tools on an on-demand compaction request should match those used in the rest of the conversation. On-demand compaction is the Claude API beta (`compact-2026-09-04`) in which the application sends `compaction` of type `summarize` and gets a summary block back. On a model with preserved thinking, a mismatch has a cost: it invalidates the thinking in any turns that the application keeps. A conversation with no system prompt and no tools sends neither on the compaction request.